**Group DM routine in Claude Tag: can it report elsewhere?**

*"Three of us have a Slack group DM with Claude and set up a recurring check there. Can the output go to our team's public channel?"*

It can't. A routine, which is Claude Tag's term for standing work such as a scheduled job, that was created in a group DM delivers its output to that group DM and nowhere else. If the wider team should see the results, ask Claude to stop the group DM routine and set up a replacement from the channel where you want them to appear. A job posts into the channel it belongs to, so creating it there puts the output in front of that team.